**Q: Models like Claude were trained on enormous amounts of text. So why does anyone talk about limits on how much of my prompt a model can handle?**

Those are two separate things. The training corpus is the large body of data the model learned from. Your prompt lives in the context window, which is the amount of text a language model can look back on and reference while generating new text. Think of the window as the model's "working memory."

Its size has practical effects. With a larger context window, a model can process and respond to longer, more complex prompts. A smaller one might limit how well the model handles long prompts, or how well it stays coherent over an extended conversation.